**I've always treated Claude Approvals as a read-only status line on my PRs. Is the check all there is, or can I interact with it?**

There is more than the check. Claude Approvals supports comment commands for working with it on a GitHub pull request.

They come in addition to what Approvals posts itself. The check named **Claude Approvals** has a title saying what is still needed, such as **Waiting on human review from any person (1/2)**. Claude also posts a comment with the reasons, and your repository's policy, written in `.claude/approvals.yml`, can let Claude post an approving review. Approvals is part of Claude Ship and is in public beta for Claude organizations on Team and Enterprise plans, on github.com, including GitHub Enterprise Cloud.